**JSONPath syntax accepted by `oidc.groups_jsonpath`**

The `groups_jsonpath` field, in the `oidc` section of the Claude apps gateway's `gateway.yaml`, reads groups from a list of objects in the identity provider's token. It accepts these parts of RFC 9535 JSONPath:

- `.name` or `['name']`: a field
- `[*]`: each entry in a list
- `[?@.field=='value']`: the entries whose `field` is that string

The field needs v2.1.331 or later on each gateway replica, since older gateways fail to boot with it.